# Code review: `claude-runner.service` for a Claude Code self-hosted runner

This unit, saved as `/etc/systemd/system/claude-runner.service`, runs a Claude Code self-hosted runner on a Debian or Ubuntu x86-64 VM through the self-hosted Agent Proxy (public beta).

```ini
[Unit]
Description=Claude self-hosted runner
Requires=claude-runner-egress.service
Wants=network-online.target
After=claude-runner-egress.service network-online.target

[Service]
User=claude
Group=claude
ExecStartPre=+/usr/sbin/nft list chain inet claude_runner runner
ExecStartPre=+/usr/bin/test -s /etc/claude/environment-secret
ExecStartPre=+/usr/bin/mkdir /var/lib/claude-runner-started
ExecStart=/usr/local/bin/claude self-hosted-runner --environment-secret-file /etc/claude/environment-secret --base-dir /workspace --capacity 1
Environment=SELF_HOSTED_RUNNER_AGENT_PROXY_URL=https://<proxy-host>:8443
Environment=NODE_EXTRA_CA_CERTS=/etc/ssl/agent-proxy-cas.pem
Environment=SSL_CERT_FILE=/etc/ssl/certs/ca-certificates.crt
Environment=REQUESTS_CA_BUNDLE=/etc/ssl/certs/ca-certificates.crt
NoNewPrivileges=yes
CapabilityBoundingSet=
RestrictAddressFamilies=AF_UNIX AF_INET AF_INET6 AF_NETLINK
SystemCallFilter=~@keyring io_uring_setup io_uring_enter io_uring_register
SystemCallErrorNumber=EPERM
SystemCallArchitectures=native
TemporaryFileSystem=/run:ro
PrivateTmp=yes
KillMode=mixed
TimeoutStopSec=90
```

**Ordering.** The runner requires `claude-runner-egress.service` and starts after both that unit and `network-online.target`.

**Account and command.** User and group are both `claude`. The runner reads its secret from `/etc/claude/environment-secret`, uses `/workspace` as its base directory, and has a capacity of 1.

**Pre-start lines.** One lists the `runner` chain in the `inet claude_runner` table, one tests the secret file, and one creates `/var/lib/claude-runner-started`. The secret therefore has to be in place before the start, and a second start fails at `mkdir`. Removing that directory and starting again is allowed only when the first start failed before any session ran and the cause is fixed. In every other case, replace the VM.

**Environment.** Fill in `<proxy-host>` in the proxy URL on port 8443. The certificate variables use two different files: `NODE_EXTRA_CA_CERTS` points at `/etc/ssl/agent-proxy-cas.pem`, while `SSL_CERT_FILE` and `REQUESTS_CA_BUNDLE` share `/etc/ssl/certs/ca-certificates.crt`.

**Hardening and shutdown.** The lines from `NoNewPrivileges=yes` to `PrivateTmp=yes` harden the service, and `CapabilityBoundingSet=` is left empty. `KillMode` is `mixed`. Treat the 90 in `TimeoutStopSec` as an example and size it to the runner's shutdown timing.